Model Context Protocol (MCP) changes who does the work of building tools for Claude. With MCP, someone else has already implemented them and packaged them in an MCP server, an interface to an outside service. Developers can rely on those servers to handle the connection to external services instead of maintaining a complex set of integrations on their own.